A C# programmer new to mixing managed and native code is hardening a Zoom video client for a support desk. He worries about objects that never get freed and errors that escape unhandled.

Three items in the production checklist of the Zoom plugin's Video SDK Windows guide address this. Memory: track and clean up all native handlers. The guide's review had found a `RemoteVideoHandler` leak in the C++/CLI Wrapper and recommended storing each handler and deleting it in `UnsubscribeFromUserVideo`. Disposal: implement `IDisposable` with a destructor/finalizer, a pattern the review found missing from `ZoomSDKInterop.cs` in both the WinForms and WPF samples. Error handling: wrap all SDK calls in try/catch, as the WinForms sample did for all its operations.